A photography studio calls its shoot-planning agent's saved notes "Lighting & Lens Notes". The developer wonders what folder name that produces, and whether the agent could create a scratch folder beside it.

Claude Managed Agents mounts every attached memory store (beta; text documents that persist across sessions) as a separate directory under `/mnt/memory/`. The directory name comes from the display name: it's lowercased, and each run of non-alphanumeric characters becomes a single hyphen. "Demo Memory" yields `/mnt/memory/demo-memory/`, and by that rule the studio's store yields `/mnt/memory/lighting-lens-notes/`. Code should still read the exact value from `mount_path` on the session's memory-store resource.

The scratch folder won't work. The sandbox mounts the parent `/mnt/memory/` read-only, so writes there fail unless they land under a store's mount path. On self-hosted sandboxes the directory is a synced local copy, and Amazon Bedrock uses memory tools without a mount.